Switching an Amazon Bedrock account to the retention mode `none` for zero data retention (ZDR) sometimes has to be undone, for example when a test request returns a `ValidationException` about the retention mode. Undoing it requires knowing what the mode was before, so a company offering ZDR to end customers records the existing mode first. For the `bedrock-runtime` endpoint, the AWS CLI prints that mode with this command:

```bash
aws bedrock get-account-data-retention --region us-east-1
```